**Half our staff are nervous about AI and nobody has time for scheduled training sessions. What can they work through on their own?**

Point them to the "Claude for nonprofits partnership guide for all users" on Claude Academy. It is self-paced, so each person can move through it when their schedule allows. The guide has two aims: helping nonprofit staff build confidence with Claude, and helping them discover practical applications for their own role. That second aim means a program coordinator and a fundraiser can each look for the uses that fit their own job. You'll find it among the "Start here" resources in the Claude for nonprofits collection.